To learn which JSON-RPC error a library-catalog MCP server sent back, Diego has been slicing numbers out of error text with a regular expression. The MCP Inspector CLI makes that unnecessary. Some of its error envelopes, the single JSON lines written to stderr on a non-zero exit, lift structured fields out of `message` for scripts to branch on.

An envelope whose `code` is `server_error` carries the server's `jsonRpcCode`, and also `jsonRpcData` when the server sent it. One whose `code` is `oauth_error` carries the authorization server's `oauthError` and `oauthErrorDescription`.

Diego reads the number directly, with `<server>` standing for his server's command, URL or config entry:

```bash
mcp-inspector --cli <server> --method tools/list 2>&1 | tail -1 | jq .error.jsonRpcCode
```

His script should check `.error.code` first, because these fields belong to those two failure types.